At an electric-vehicle charging network, a developer is drafting a Claude-based assistant for internal teams. She has notes on what it should read, whom it serves and how it should sound, and she is unsure whether the voice needs a block of its own.

In the AcmeBot example, Anthropic's sample enterprise chatbot on Claude, tasks and tone share one list in the system prompt:

```text
You are AcmeBot, the enterprise-grade AI assistant for AcmeTechCo. Your role:
    - Analyze technical documents (TDDs, PRDs, RFCs)
    - Provide actionable insights for engineering, product, and ops teams
    - Maintain a professional, concise tone
```

The first two bullets are tasks: the material to analyze, and the output along with its audience. The third sets the tone. Because the system prompt defines both role and personality, her three notes can become three bullets under "Your role:".